# Troubleshooting: effort level surprises in Claude Code

The `effortLevel` setting in Claude Code, for example `{"effortLevel": "xhigh"}`, is a default amount of reasoning for models that have no saved level. It is unset unless you add it to a settings file. Higher levels reason more deeply on complex problems, and lower ones are faster and cheaper on straightforward tasks. Several other controls also affect effort, which explains the symptoms below.

**I ran `/effort high`, but `effortLevel` in my settings file didn't change.**
That is expected. In an interactive session on your own machine, `/effort low`, `medium`, `high` or `xhigh` stores the level for the active model under the `modelSettings` key. Versions before v2.1.251 wrote `effortLevel` instead.

**I edited `effortLevel`, and one model still uses another level.**
Look for a saved level for that model under `modelSettings`. When both are in the same settings file, Claude Code uses the model's saved level.

**My `/effort` choice was gone in the next session.**
The command lasts for the current session only when that session is attached to a remote worker, is a `-p` run, or runs in the Agent SDK. Some picks in interactive sessions are also limited to the session. Read the message that `/effort` prints, because it states whether the level was saved.

**The session ignores both my setting and my `--effort` flag.**
Check the environment for `CLAUDE_CODE_EFFORT_LEVEL`. The flag overrides `effortLevel` for one session, and this variable overrides both of them.